**What is coming out of all those sessions?**

A product director is asked whether her team mostly gets code, written drafts or analysis out of Claude. She can see that usage is high, but she can't describe the results.

Two sections of a smart report answer this. Smart reports are available on Claude Enterprise plans and are off until turned on in the organization's settings. The Deliverables produced section groups sessions by the type of output that was produced, for example analysis, documentation, content drafts, and code. The Task outcomes section shows what each session produced. For the question about the overall mix, she reads Deliverables produced, where the sessions are sorted by output type. To see results at the level of sessions, she turns to Task outcomes. Both draw on the sample of transcripts that Claude reads within the report's scope.